Before leaving the office, a real estate agent named Colm usually emails himself notes from the listings he researched with Claude beside his browser, fearing the conversation is stuck on that computer.

He can skip the email when the Claude in Chrome side panel runs as a Claude Cowork session. It does so on Max, Ultra, and Team plans, on Pro plans as the rollout arrives, and on Enterprise plans where an admin has enabled Claude in Chrome and Cowork in the cloud. Every side panel session is then saved and appears in his history like any other Cowork session.

Sessions live with his Claude account rather than with the machine he started on. Colm can pick up the same session on the web, in Claude Desktop, or on Claude Mobile, even though the extension itself isn't supported on mobile devices.